**The 825-day certificate of `cma-dispatcher`**

`cma-dispatcher`, the deployment that assigns each session a sandbox pod in a Kubernetes install of self-hosted Claude Managed Agents, has a certificate valid for 825 days. Renew it before expiry by reusing part of the install. In the step "Create the sandboxes' namespace and certificate," run the `openssl` command again, followed by the two `kubectl` commands that come after it. Finish with a restart:

```bash
kubectl -n cma rollout restart deployment/cma-dispatcher
```